**I planned to generate each customer's enrollment link once and store it permanently in our database. Those links don't go stale, right?**

They do. In the beta User Profiles API, the Create Enrollment URL endpoint returns a `BetaUserProfileEnrollmentURL` object, and its `url` is valid only until the time given in the same object's `expires_at` field.

`expires_at` is a date-time string in RFC 3339 format, for example:

```
2026-03-15T10:15:00Z
```

If you store a link, store `expires_at` with it and compare it with the current time before sending the link out. Read the deadline from each response, and get the link to your end customer before it passes.

This applies to enrollment URLs, which lead to the Verification Portal from Claude Platform on AWS. On the Claude API, you create an action URL instead.